**Could `model_id_overrides` quietly redirect our agents from Opus to Haiku without editing any agent definitions?**

No. On a self-hosted Claude Managed Agents server, `inference.model_id_overrides` handles one case: your cloud account holds a model under an ID that differs from the one the server sends. The key is the Claude API ID, and the value is your account's ID for that same model. The two must name one model, because the server builds every request for the model that the agent names.

A valid use is a Microsoft Foundry deployment with a custom name. The server sends the model ID as the deployment name, so you map the ID to the real deployment:

```yaml
inference:
  provider: foundry
  foundry:
    resource: my-resource
  model_id_overrides:
    claude-opus-5-6: team-a-opus
```

Here, `team-a-opus` has to be a deployment of `claude-opus-5-6`.